# `capability_access_all` and `capability_access_all_ga` compared

In the Anthropic Terraform provider's `anthropic_beta_rbac_role_permissions` data source, each permission row pairs an `action` with a `resource`, and the set of possible actions depends on the kind of resource. When the resource is an `organization`, the action belongs to one of three families: a product-feature entitlement such as `chat`, an admin-panel permission entitlement matching `permission_*`, or a blanket capability-access mode. A blanket mode is a single row that stands for many product-feature entitlements, and there are two of them.

| | `capability_access_all` | `capability_access_all_ga` |
|---|---|---|
| Coverage | Every product-feature entitlement but one | The subset of those that are for stable features |
| `inference_hooks_inspection` | Excluded | Excluded, since the subset is drawn from the same set |
| Timing | No timing condition stated | The subset as it stands at permission-check time |
| Model-access entitlements | Not granted | Not granted |

The single exception under `capability_access_all` is `inference_hooks_inspection`. A role holds that entitlement only through its own row, so a blanket grant never implies it.

What separates the narrower mode is its dependence on feature status. `capability_access_all_ga` covers stable features only, and the membership of that group is whatever it is at the moment the permission is checked.

Both modes matter to anyone who enumerates a role's grants feature by feature. The provider's documentation warns that such a consumer should count a blanket row as granting each product-feature entitlement it covers; a consumer that fails to do so will under-report the role's effective access.